MLflow Skills, a Claude marketplace plugin used from Claude Code, supports two lookup prompts alongside its tracing and evaluation work. The prompt "search MLflow docs for [topic]" queries the official MLflow documentation, with the subject of interest filled in for the bracketed placeholder. The prompt "query my MLflow metrics" fetches aggregated performance data. The plugin requires MLflow 3.8+.